**Q: My understanding is that odd environment settings, like variables that only work when set at a certain stage, count as fair game for CLAUDE.md. Correct?**

Correct. The update guidelines of the claude-md-improver skill, in Anthropic's CLAUDE.md Management plugin, call these configuration quirks and recommend adding them as "Environment-specific knowledge." They give two examples in a Config section:

```markdown
## Config

- `NEXT_PUBLIC_*` vars must be set at build time, not runtime
- Redis connection requires `?family=0` suffix for IPv6
```

The first concerns timing: `NEXT_PUBLIC_*` variables have to be set when the project is built rather than when it runs. The second concerns a connection detail, a Redis connection that needs the `?family=0` suffix for IPv6. Both illustrate the kind of note to write for your own environment.